**Refusing one tool call versus halting the session in Claude Managed Agents**

A client has two ways to hold an agent back, and they differ in scope. Both are events sent through `client.beta.sessions.events.send()` in the TypeScript SDK.

The narrow one is a denial. It is available when a tool call evaluates to `ask`, which happens under two conditions: the tool's `permission_policy` is `{ type: 'always_ask' }`, or it is `{ type: 'auto' }` and the server came to no determination about the call. The client spots such calls on the stream and answers with `user.tool_confirmation`:

```ts
for await (const event of stream) {
  const isToolUse =
    event.type === 'agent.tool_use' ||
    event.type === 'agent.mcp_tool_use' ||
    event.type === 'agent.custom_tool_use'
  if (isToolUse && event.evaluated_permission === 'ask') {
    await client.beta.sessions.events.send(session.id, {
      events: [{
        type: 'user.tool_confirmation',
        tool_use_id: event.id,
        result: (await approve(event)) ? 'allow' : 'deny',
      }],
    })
  }
}
```

Here `approve()` is application code. It consults a person or a rule chosen by the developer, and with no one attending it should come back negative. The `result` is either `'allow'` or `'deny'`. A denial may also carry `deny_message`, an optional field permitted only alongside `'deny'`, whose text reaches the agent as the reason for the refusal.

The broad control is an interrupt, which addresses the running session as a whole:

```ts
await client.beta.sessions.events.send(session.id, {
  events: [{ type: 'user.interrupt' }],
})
```

Its effect is delayed. Work proceeds up to a safe boundary, and the session becomes idle after that point. A developer who objects to a single pending action, such as one file deletion, denies that call and says why. A developer who wants the current run to stop sends the interrupt.